Hobby astronomers feed a club's research notebook with all kinds of material: PDFs from their laptops, links to papers online and plain observation notes. The C# developer has been extracting text from everything by hand and gluing it into one prompt string for Claude.

PDF and document input on the Claude API handles this more directly. In the C# SDK, a document is a content block of type `DocumentBlockParam`. Its source is a `DocumentBlockParamSource`, a union with five options: `Base64PdfSource`, `UrlPdfSource`, `PlainTextSource`, `ContentBlockSource` and `FileDocumentSource`.

For the notebook, a laptop PDF encoded as base64 matches `Base64PdfSource`, a link to a PDF matches `UrlPdfSource`, and typed notes match `PlainTextSource`. The block type stays the same and only `Source` changes:

```csharp
new DocumentBlockParam { Source = new Base64PdfSource { Data = base64String } }
```

The block goes into a user message's `List<ContentBlockParam>`.